**Plugin recommendations need Claude Code analytics on**

A CLI's `<claude-code-hint />` tag, which recommends an official-marketplace plugin, produces no prompt in any Claude Code session where analytics are off. One way that happens is running on a third-party provider such as Amazon Bedrock, where telemetry is opted out automatically. Another is setting an environment variable, for example `CLAUDE_CODE_DISABLE_NONESSENTIAL_TRAFFIC`, `DO_NOT_TRACK` or `DISABLE_TELEMETRY`.